The `user.tool_confirmation` event, which a client sends to confirm a tool call, needs its own request on a self-hosted Claude Managed Agents server. If you send it together with another confirmation, a message, or a tool result, the server returns a `400` error. Sessions with async tools are exempt from this limit.